The YouTube Transcriber plugin for Claude ships with a single skill, named `youtube-transcriber`. This skill produces transcripts of YouTube videos and playlists by taking the auto-generated captions directly from the browser. Its own description makes three claims about cost and dependencies: it needs no API key, it relies on no external service, and it is completely free.